**`user-updated` (Zoom Video SDK for Web)**

`user-updated` is the event through which the Zoom Video SDK for Web reports participant state updates, such as a change in mute or video status. The expected response is to re-check participant states by calling `client.getAllUser()`, which returns the list of participants. The listener is registered on `client`, the object made with `ZoomVideo.createClient()`.

```javascript
// Participant state updates (mute, video, etc)
client.on('user-updated', (payload) => {
  // Re-check participant states
  const users = client.getAllUser();
});
```